A journalist profiling European AI startups wants to know whether one automation company began as a consumer product or grew out of research. For Agemo, the maker of CodeWords, Anthropic's case study gives the history. Agemo started as an applied AI lab focused on building an AI system that could generate back-end systems for workflow automation. To develop AI reasoning capabilities, the company worked with François Chollet, inventor of Keras, and Mike Knoop, co-founder of Zapier. Its focus then shifted to CodeWords, a Claude-powered platform where non-technical users build automations by chat. The case study described the shift as bringing that technical foundation into a product anyone can use.